**`admin.read_keys` (Claude apps gateway)**

`read_keys` holds read-only API keys for the admin endpoints of a Claude apps gateway. It is an optional array of `{id, key}` entries in the `admin` block of `gateway.yaml`. A client that sends one of these keys as `x-api-key` can call every `GET` admin endpoint, which includes listing spend caps, fetching one cap by ID, and reading `/effective` and `/audit`.

```yaml
admin:
  read_keys:
    - { id: reporting, key: "${GATEWAY_ADMIN_READ_KEY}" }
```